Which exchanges does a stock lookup cover, what currency is the price in, and when is the lookup the right call? Claude can't find these answers in "Gets the stock price for a ticker." A stronger version says that the tool returns the latest trade price in USD for a symbol on a major US exchange, that it applies to questions about a stock's current price, and that it returns nothing else about the company. It also explains `ticker` with a sample such as AAPL. In a Claude API tool definition, this text belongs in the tool's `description` and in each parameter's description inside `input_schema`.